Grace handles vendor procurement at a large manufacturer. While comparing AI models for the engineering group, she reaches a line on her evaluation sheet about data retention options and asks whether Anthropic's top 5.6 model offers a no-retention arrangement.

Claude Opus 5.6 is available with Zero Data Retention, abbreviated ZDR. Two conditions apply. The customer must be an eligible enterprise customer, so Grace needs to confirm her company qualifies. Access must also come through one of two routes: the Claude Platform, where the model ID is `claude-opus-5-6`, or a cloud platform that has a relationship with Anthropic or its partners. Anthropic made this ZDR statement about Opus 5.6 by name when it released the model alongside Claude Sonnet 5.6.